# Zoom Dashboard Scopes: Broad and Narrow

The partner-built Zoom plugin for Claude, kept in the GitHub repository anthropics/knowledge-work-plugins, carries a catalogue of Zoom's classic OAuth scopes inside its oauth skill. The file is `skills/oauth/references/classic-scopes.md`, and it draws on developers.zoom.us/docs/integrations/oauth-scopes/. A scope is a named permission, and each entry in the catalogue gives the scope's name, a short description and a list of associated APIs.

Two scopes in the Dashboard group are broad. The first, `dashboard:read:admin`, is described as "View Dashboard data". Its list covers List meetings and List webinars, the details and participants of meetings and webinars, participant QoS (quality of service) data and QoS summaries, meeting quality scores, and sharing/recording details. It also covers post-meeting and post-webinar feedback, client feedback and satisfaction, client versions, chat metrics, CRC port usage, and Zoom Rooms details and issues.

The second broad scope, `dashboard:master`, is described as "View sub account's Dashboard data". The plugin's reference gives it the same APIs with one exception: List meetings appears under `dashboard:read:admin` and is absent from `dashboard:master`.

Six narrower admin read scopes sit beside the broad pair, each limited to one area of the Dashboard:

- `dashboard_crc:read:admin` concerns CRC usage.
- `dashboard_home:read:admin` concerns the overview of Meetings and Zoom Rooms usage.
- `dashboard_im:read:admin` concerns team chat messages.
- `dashboard_meetings:read:admin` concerns meetings.
- `dashboard_webinars:read:admin` concerns webinars.
- `dashboard_zr:read:admin` concerns Zoom Rooms.

The broad names put a colon directly after `dashboard`, while the narrow names add an underscore and an area before the colon.